Dividing by 100 turns a Claude Enterprise cost figure into dollars: `"96000.000000"` becomes $960.00 USD, and `"86400.000000"` becomes $864.00 USD. The values arrive as strings, with the unit in cents. If the organization is on a seat-based Enterprise plan, neither dollar result reflects usage that its seats cover. These rules describe the two fields named `list_amount` and `amount`, which appear in each cost row of the Usage and Cost Analytics API, such as a row in the beta report by claude.ai project and project tag.